When a Claude Enterprise organization wants data on how its claude.ai users work with Claude Code, the key type to use is an Analytics API key, not an Admin API key. The Admin API's Claude Code Analytics API is not where that activity is reported. Claude Code activity for those claude.ai users comes from the Claude Enterprise Analytics API.